A white-label chatbot builder is modeling two clients: a bicycle manufacturer that uses the bot internally, and an agency that passes Claude on to its own customers. A developer also suggests recycling records from departed clients and editing them whenever details shift.

Enterprise Frontier Safeguards (EFS) on Claude Platform sets rules for each idea. The bicycle manufacturer gets a single user profile. The agency serves Claude to its own customers, so it needs two user profiles instead of one.

Recycling is out: the eligibility mark covers only the customer it was made for, so a profile isn't reused for another customer. Frequent edits are out too. A customer's user profile shouldn't change, and when a change is needed, it shouldn't happen more than once in any 30-day period.